An office manager at a dental clinic, Hannah has two jobs on her list. She needs to set up phone service for a newly hired receptionist, and she also wants a quicker way to keep up with her own calls and texts. She asks whether one Claude add-on can do both.

RingCentral Phone for Claude fits only the second job. Its marketplace listing says it is designed for individual users who want a faster way to stay on top of day-to-day communications. It is focused on personal communication workflows, and the listing states that account administration, provisioning, and team-wide system management are outside that focus. Hannah can use it for her own missed calls, messages and voicemail, but setting up the new hire is provisioning, which RingCentral Phone is not meant for.